In Claude's Managed Agents, an `agent.message` event comes without citations for search results. Search results are `search_result` blocks, your own text labeled with a source and title, which Managed Agents accepts in tool results. Setting `citations.enabled` to `true` on all of those blocks doesn't change the outcome: the `agent.message` events remain free of citations. Each block must still include `citations`, with `enabled` set to `true`, when it is sent to Managed Agents.